A service whose only Model Context Protocol (MCP) endpoint speaks the deprecated Server-Sent Events (SSE) transport doesn't need a special command on Claude Code v2.1.265 or later. Those versions try HTTP and, when the server turns it down, fall back to SSE automatically. You therefore register the service just as you would an HTTP server, with `--transport http`:

```bash
claude mcp add --transport http <name> <url>
```

Earlier versions of Claude Code lack the fallback and need `--transport sse` for such a server.